**Saw "Dreams" mentioned alongside Claude Managed Agents. Is that some kind of idle-time chat mode?**

*The name tells me nothing, and I can't work out whether my agent talks to anyone during it.*

It's a memory curation feature. In Claude Managed Agents, an agent saves what it learns in a memory store. A dream is an asynchronous job in which Claude reads that store next to transcripts of the agent's past sessions and then writes a new, reorganized store. The new store has duplicates merged, outdated or contradicted entries brought up to the latest value, and insights that Claude surfaced from the transcripts. Dreams are in research preview on the Claude API, so you have to request access before using them.